# Decision record 014: moving a polyglot repository to the October 2026 Claude SDKs

**Status:** accepted

**Background.** Our repository calls the Claude API from four languages and scripts some tasks with the `ant` CLI, Anthropic's command-line tool. On October 21, 2026, Anthropic released API version `2026-10-21`, along with client versions that send it by default.

| Component | Client | Target version |
|---|---|---|
| Storefront | PHP SDK | 1.0.0 |
| Billing service | C# SDK | 13.0.0 |
| Back office | Ruby SDK | 2.0.0 |
| Ingest worker | Go SDK | 2.0.0 |
| Ops scripts | `ant` CLI | 2.0.0 |

We have no code on the other three SDKs from that release: Python 2.0.0, TypeScript 1.0.0 and Java 3.0.0.

**Decision.** Each component upgrades separately, and each upgrade tracks three items.

1. *API version.* The default becomes `2026-10-21`, so the owner follows Anthropic's migration guide for that version.
2. *Client changes.* These releases also contained breaking changes that do not depend on the API version, so the API migration alone does not cover them.
3. *License.* The new SDK and CLI versions were licensed under Apache 2.0 instead of the MIT License. The owner updates our dependency inventory in the same change.

**Related but separate.** The ingest worker splits documents to stay under a 32 MB request cap. On October 28, 2026, the maximum request size for the Messages API and the Token Counting API rose from 32 MB to 128 MB on the first-party Claude API, which is where the worker sends its traffic. We will raise the worker's cap in its own change, so that a regression can be traced either to the SDK upgrade or to larger requests.